**Is there Go support for Claude on Amazon Bedrock?**

*Our backend is all Go. Can I use Anthropic's SDK to call Claude through Bedrock, or must I go through AWS's libraries for everything?*

The Anthropic Go SDK supports Amazon Bedrock through a `bedrock` package under `github.com/anthropics/anthropic-sdk-go`. For the `bedrock-runtime` endpoint, which serves Claude through the `InvokeModel` and `Converse` APIs, add it with:

```bash
go get github.com/anthropics/anthropic-sdk-go/bedrock
```

Before making calls, you need an AWS account with programmatic access and working credentials, which `aws sts get-caller-identity` verifies. Anthropic's Go example for listing available models also needs AWS's Bedrock client, installed separately with `go get github.com/aws/aws-sdk-go-v2/service/bedrock`.